You're writing a validator for a media-library agent that saves stock footage, so malformed download reports get caught before they're sent. The browser use tool (`browser_toolset_20260801`) defines these rules for download entries in a `browser_state` block's `state_changes`.

Each entry carries only the fields its `type` declares:

- `download_started`: `download_id`, `url`
- `download_completed`: `download_id`, `url`, optional `path`, optional `size_bytes`
- `download_failed`: `download_id`, `url`, optional `error`

A `path` on a `download_started` entry is therefore out of place. `size_bytes` is a non-negative integer, so a placeholder of `-1` for an unknown size doesn't fit, and you should omit the field. `download_id` must be non-empty. `download_id`, `url`, `path` and `error` are each at most 4,096 characters, with no control characters and no Unicode line or paragraph separators, so flatten a multi-line browser message first.